A Go service for a hotel chain creates concierge agents and tells each one where its model calls should run. It worked for months on self-hosted Claude Managed Agents. After the operations team pointed the server at `vertex`, new agents were refused while old ones carried on.

The field involved is `inference_geo`, spelled `InferenceGeo` in Go and C# and `inferenceGeo` in Java and PHP. It pins the region where inference runs, and it works only when the inference provider is `anthropic`, the Claude API. With any other provider, the server refuses requests that set it, so the Go code has to drop the field.

The old agents are the quieter problem. They keep running and still display their region, but the server ignores it without warning. Anyone leaving `anthropic` should confirm beforehand that the new provider runs in the region those agents pin.